**What exactly does `read_only` guarantee for a memory store when the sandbox is mine?**

It guarantees that changes aren't uploaded to the store, and nothing more. On a self-hosted Claude Managed Agents environment, the SDK worker places a working copy of the store under `/mnt/memory/`, and `read_only` doesn't make those local files immutable. The agent's `bash` tool can still change them.

Suppose a bash command rewrites a price list in the local copy. The store that Anthropic hosts is protected from that edit. Later tool calls in the same session, however, read the rewritten list, and they continue to do so until the store next changes that memory. If the agent must not alter even its local view, disable `bash` or mount the path read-only.